**Capability fields in SDK model info**

SDK model info in Claude Code gained three fields in version 2.1.49:

```
supportsEffort
supportedEffortLevels
supportsAdaptiveThinking
```

The Claude Code changelog says they were included so that consumers of the SDK can discover model capabilities. Two of the field names concern effort, and the third concerns adaptive thinking.